A 400 error can hit requests that still carry a project ID once Enterprise Frontier Safeguards (EFS) is off for that Amazon Bedrock project. So when an end customer exits EFS or their approval is lost, the platform removes the project from their requests before changing the enrollment. Their retained requests are then stored and reviewed by Amazon. The enrollment change itself is `put-trusted-access-program-project-enrollment` run with `--opt-in disabled`:

```bash
aws bedrock put-trusted-access-program-project-enrollment \
  --program-identifier anthropic-efs \
  --project-identifier "$PROJECT_ID" \
  --opt-in disabled \
  --region us-east-1
```